**Q: We're a tiny company, only about eight of us. I assumed the Deel plugin for Claude was built for big enterprises with thousands of staff. Is it?**

Not only for them. Deel's listing in the Claude marketplace addresses managers of small and large teams alike: "Whether you're managing a team of 5 or 5,000, Deel brings your people data and workflows directly into Claude." A team of eight falls inside that range. The same listing says that with the plugin you can ask questions, get instant answers, and make decisions faster and securely. Those are Deel's claims about its plugin, which works by connecting Claude to your Deel account.